**Telling a task from an ordinary result in MCP**

Because an MCP server that supports tasks may answer `tools/call` with either a final result or an asynchronous handle, the response needs a marker that distinguishes the two. The task's state also needs a container for its status, its in-progress server-to-client requests, and its eventual result or error. SEP-2663, the Model Context Protocol Tasks extension proposal created on 2026-04-27, supplies the discriminator `resultType: "task"` as the marker and the `Task` shape as the container. Changes after finalization are covered by the current specification.